**Paused workflow runs after the agent is active again**

Workflow runs that paused together with an agent on a self-hosted Claude Managed Agents server don't restart when the agent is unpaused. They stay paused, and the time spent that way counts toward their time limits. To continue one, send the run's session a message that asks the agent to resume the run.